**Is the async tools feature still beta, and which models have it?**

*I assumed sending a tool result late was experimental and limited to one Opus model.*

Async tools on the Claude Messages API are stable, and fourteen models support them:

- Fable: `claude-fable-5-2`, `claude-fable-5-1`, `claude-fable-5`
- Mythos: `claude-mythos-5-2`, `claude-mythos-5-1`, `claude-mythos-5`
- Opus: `claude-opus-5-6`, `claude-opus-5-5`, `claude-opus-5`, `claude-opus-4-8`
- Sonnet: `claude-sonnet-5-6`, `claude-sonnet-5-5`, `claude-sonnet-5`
- Haiku: `claude-haiku-5-5`

The Claude API offers all fourteen, but not every platform does. Claude Platform on AWS, for instance, has async tools on none of the Mythos models, so confirm your model and platform together.